**Q: I keep my own builds of `bwrap` and `socat` at the front of `PATH` on Linux, so Claude Code's sandbox uses those, right?**

Not from version 2.1.346 on. That Claude Code release made a change on Linux that it marks as breaking: the sandbox starts your system's `bwrap` and `socat` even if other copies come first on `PATH`. Putting your builds earlier in `PATH` no longer selects them.

To have the sandbox use different copies, there are two managed settings. `sandbox.bwrapPath` picks another `bwrap`, and `sandbox.socatPath` picks another `socat`. If you depend on custom builds, those managed settings need to point at them after the upgrade.